Which of the Claude API's web tool versions qualify for Zero Data Retention (ZDR)? The basic ones do: search through `web_search_20250305` and fetch through `web_fetch_20250910`. One exposure remains outside that eligibility. A fetch reaches a website that someone else publishes, and parameters included in the fetched URL might be retained by that publisher. This holds for a web fetch setup that is itself ZDR-eligible.